**Q: Two configs of our Claude API research tool, and the eval only gives pass/fail on the final report. Why can't I tell which part got worse?**

Each case bundles several skills. If passing requires retrieving the right material, reasoning over it and formatting the report, the case shows 0 whenever any one of the three breaks. A retrieval miss and a formatting slip look identical in the results. That design is fine when all you need is a headline number for the tool as a whole. To learn why the configs differ, use one capability per case: some cases that test only retrieval, some only reasoning and some only formatting. A drop then points to a specific skill.